A cloud consultancy's partner is sizing a proposal for a multinational manufacturer and needs to know how large the company is, where its money comes from, and how much it spends on technology. Draup for Sales, a plugin in the Claude marketplace that draws on Draup's proprietary data, provides an account profile and financials for this purpose. According to its listing, the profile covers what the company does and where it operates. The financial side includes revenue, IT spend and R&D (research and development) spend, along with revenue broken down by business unit and by region. The partner can ask about the manufacturer and use the unit and regional breakdowns to see which parts of the business bring in the revenue.